**For a multi-step job like month-end in Claude's Small Business plugin, do I chain the skills myself, one request after another?**

You don't have to. Some skills in the Small Business plugin run a few of the other skills in sequence, so a bigger job is still one ask. `/close-month` runs `month-end-prep`, `cash-flow-snapshot` and `report-builder`. `/pay-the-bills` runs `ap-processor`, `cash-flow-snapshot` and `month-end-prep`. `/plan-payroll` runs `cash-flow-snapshot`, `invoice-chase` and `payroll-prep`. These combined skills don't go start to finish unattended, though: Claude asks for your decision between steps, so expect to be part of the run. A skill here means a set of instructions Claude follows for a specific task.